`id` is a deprecated field in the response of the Delete project endpoint of Anthropic's Compliance API, `DELETE /v1/compliance/apps/projects/{project_id}`. Its replacement is `claude_project_id`, the string that holds the ID of the deleted Claude project. The two fields always carry the same value, so code that reads `id` gets an identical result by switching to `claude_project_id`.